A platform has to see three things turn `active` before it continues onboarding a customer to Enterprise Frontier Safeguards (EFS). One is Anthropic's approval, reported on the customer's user profile as `programs.efs.status` (C# and Go: `Programs.Efs.Status`). The other two are features. An approved customer with a feature that remains `inactive` isn't ready to continue, and the stuck feature calls for troubleshooting. The features in question are named `storage` and `human_review_exemption`.